**When to retest a managed hook for Claude Desktop SSH sessions**

A hook that passed its test on a remote machine needs a second test when a new managed source appears. Two changes trigger this: beginning to deliver server-managed settings, and rolling out a Claude Code MDM (mobile device management) policy. After either, review how the machine's managed settings combine, confirm that Claude Code still applies the source holding the hook, and try the hook once more in a new Claude Desktop SSH session.